A solar installer's job-notes importer marks a conversation as permanently gone whenever its transcript request fails with 404. A few brand-new Cowork web sessions end up marked that way by mistake.

The `status` field in the Compliance API's remote session list explains it. A cloud session is `pending` while it is being provisioned and has no transcript yet. Until provisioning completes, `GET /v1/compliance/apps/sessions/remote/{session_id}/messages` returns 404 for it.

The importer should check `status` first, set `pending` sessions aside, and request their messages on a later pass. The remaining values are `active`, `paused`, `archived` and `failed`, and unrecognized ones should be passed through. There is no status for deletion, since deleted sessions are never returned. These endpoints serve Claude Enterprise organizations and need a Compliance Access Key with `read:compliance_user_data`.